**When MCP servers disappear at the next launch**

A Claude Code user may start a session and find that servers from plugins, `~/.claude.json` and `.mcp.json` are all unavailable, that `--mcp-config` no longer adds servers, and that the claude.ai connectors Claude Code normally fetches are missing. Together these are the effects of an administrator deploying `managed-mcp.json`. The connectors can return if the administrator chooses to allow them alongside the managed set of servers.